Starring or unstarring a channel or contact user in Zoom chat is done through the API called Star or unstar a channel or contact user. In the Zoom plugin for Claude, found in Anthropic's knowledge-work-plugins repository, this API is the sole entry under the classic OAuth scope labeled "Manage your chat event info". That scope's name is `chat_event:write`.